Because a Gong API key stays linked to whichever admin created it, the account used to create Claude's key matters. Where possible, create it from a dedicated admin account rather than an individual's everyday one. The person who produces the access key and its secret must be a Gong technical admin, and those two values then go into the Gong connector for Claude Tag.